**Summing a grouped report**

Add up every row of a Claude Enterprise cost report by project and project tag (beta, access to project tags required), including all pages, which the Python SDK requests for you:

```python
from decimal import Decimal
import anthropic

client = anthropic.Anthropic()

rows = client.beta.organization.analytics.cost.list(
    starting_at="2026-11-01T00:00:00Z",
    ending_at="2026-12-01T00:00:00Z",
    group_by=["claude_project_id", "tags.claude_project[cost_code]"],
    limit=1000,
)

print(sum(Decimal(row.cost.amount) for row in rows))
```

The sum, in cents, should differ from the range's total only by rounding in the final decimal places. That reference total is the single row that the Usage and Cost Analytics API returns when the same request omits both group-by values.